**Worked example: matching a new automation to the n8n plugin's tools**

Suppose a user who has added the n8n plugin from the Claude marketplace wants to build a new automation, test it and publish it. The steps below match each part of that job to the plugin's tools. The order is one plausible illustration and is not a required sequence.

1. **Look around the instance.** The user first wants to see what exists. The plugin offers `search_projects` for searching projects, `search_folders` for searching folders and `list_credentials` for listing credentials.

2. **Look up nodes.** Questions about n8n nodes map to three tools: `search_nodes`, `get_node_types` and `get_suggested_nodes`.

3. **Create and validate.** The tool that creates a workflow is `create_workflow_from_code`, and the tool that validates one is `validate_workflow`.

4. **Test.** Two tools relate to testing, namely `prepare_test_pin_data` and `test_workflow`. Together with the two tools in step 3, they make up the plugin's four tools for creating, validating and testing workflows.

5. **Publish.** Once the user is satisfied with the test, `publish_workflow` is the tool for publishing the workflow.

6. **Unpublish if wanted.** Should the user later decide that the workflow should no longer be published, the plugin has the opposite tool, `unpublish_workflow`.

The example touches twelve tools in all: three for projects, folders and credentials, three for nodes, four for creating, validating and testing, and two for publishing and unpublishing.